A data engineer at an asset manager is asked by her director what an AI risk tool at another firm actually runs on, and whether it is that firm's first step into AI. She wants a short, accurate answer.

The tool is Millennium's digital risk analyst, co-developed with Anthropic and announced on August 6, 2026. According to Anthropic, two things power it: Millennium's proprietary data and Claude's frontier intelligence. It is designed to tackle critical risk workflows. It is also not a first step, because Claude and Claude Code were already used broadly across Millennium when the project was announced. The analyst extends that use into risk management, where its purpose is to help risk managers expedite and enrich their analysis of risk positions, meaning to make that analysis faster and fuller.